**Keeping Claude's Git commands working against an Azure DevOps repository**

HTTPS credentials for the service, plus a remote switched to the repository's `https://` URL in every clone, are what users need so that Claude Desktop chats and tasks can keep using Git with Azure DevOps. The reason is the older-servers security change, under which Git over SSH to Azure DevOps will stop working there. It applies to Claude for Government and to Claude Desktop on third-party (3P), and administrators should have users ready by January 4, 2027.